A Claude for Government allowance lasts longer when messages are targeted and complete. Users paste only the paragraphs they need. When they attach a long file, they tell Claude which section to read. They also put the requirements in the first message: what they want, who it is for, and how long it should be. Stating these up front saves going back and forth with Claude.